The doc-coauthoring skill in Anthropic's anthropics/skills repository handles outside context according to which integrations exist. If Slack, Teams, Google Drive, SharePoint or other MCP servers (servers that connect Claude to outside tools) are available, Claude mentions that they can pull in context directly. If none are detected and the user is in Claude.ai or the Claude app, Claude suggests enabling connectors in Claude settings. When the user mentions a team channel or shared document and no integration is available, Claude explains the lack of access and suggests enabling connectors or pasting the relevant content.